**Getting spans from a Claude Agent SDK agent**

Spans covering interactions, model requests, tool calls, and hooks make up the traces signal that the Claude Agent SDK exports over OpenTelemetry. This signal is in beta, so it takes one more variable than metrics or log events do. On top of `CLAUDE_CODE_ENABLE_TELEMETRY=1`, you need `CLAUDE_CODE_ENHANCED_TELEMETRY_BETA=1` and `OTEL_TRACES_EXPORTER`. For hook spans specifically, add `ENABLE_BETA_TRACING_DETAILED=1` and `BETA_TRACING_ENDPOINT`, and be aware that those two change the destination of logs and traces.

```typescript
const otelEnv = {
  CLAUDE_CODE_ENABLE_TELEMETRY: "1",
  CLAUDE_CODE_ENHANCED_TELEMETRY_BETA: "1",
  OTEL_TRACES_EXPORTER: "otlp",
};
```